An API service is required to deploy Claude as a real-time support chatbot; Python functions callable within a Streamlit environment are not enough for that purpose. The approach has two parts. The first is an API wrapper developed around the chatbot code. The second is a web interface, a user-friendly UI through which customers interact with the Claude-powered agent.